Before his team starts using a new add-on, Kenji, who looks after software for a small design agency, likes to write down exactly which tools it brings with it. The agency builds client sites in Framer, and a designer has asked to use the Framer plugin for Claude.

The plugin's listing in the Claude marketplace names nine tools:

- `exec`
- `open_project`
- `read_docs`
- `view_image`
- `list_workspaces`
- `list_projects`
- `create_upload_url`
- `create_project`
- `submit_feedback`

These are the tools of a plugin whose stated purpose is to design, update and publish Framer websites from a chat. The designer uses it by connecting a Framer account, sharing a project link, and describing what to build or change. Kenji can copy the nine names into his notes exactly as they appear above.